**Q: nf-core/atacseq assumes GRCh38 if I leave the genome off, doesn't it?**

No. In the bio-research plugin's reference for nf-core/atacseq 2.1.2, `--genome` has no default. The values listed for it are `GRCh38`, `GRCh37` and `mm10`, and the minimal command sets one explicitly:

```bash
nextflow run nf-core/atacseq -r 2.1.2 -profile docker \
    --input samplesheet.csv --outdir results --genome GRCh38 --read_length 50
```

Two other common parameters do come with defaults. `--read_length`, the read length used for optimization of MACS2 (the source of the pipeline's peak calls), defaults to 50. `--narrow_peak` defaults to true, which gives narrow peaks, and setting it to false gives broad peaks.